**A letter to the new account manager about our linked customers**

Welcome. Some of the customers you'll look after pay Anthropic for their own Claude usage in our app, through linked billing in Claude Platform OAuth. It's a Beta Service: prerelease software that might not suit production use, and whose endpoints, parameters and behavior can change under us.

Once a customer has linked, we manage them from the Claude Console or from our back end. Between them we view usage, unlink or relink a customer, and move one to another organization or off their API key.

Two IDs come up whenever you talk to engineering, and we stored both at linking time. The one beginning `uprof_` identifies the user profile, which we created for the customer inside our own organization. The one beginning `ocon_` is the `connection_id`, and it identifies the record that joins the customer's Claude organization to that profile.

Your daily view is the User profiles page, https://platform.claude.com/customers/user-profiles, though our app's **Overview** tab lists linked customers as well. Each profile shows **Requests**, **Tokens** and **Your spend** across the last 28 days. Click one and you can switch among 7, 28 and 90 days.

Don't be alarmed by a busy profile with little spend. **Your spend** covers only our cost, before Anthropic applies credits. Whatever the customer pays for is counted in **Requests** and **Tokens** and contributes nothing to that column. If a customer asks what they paid or what their rates are, the page can't tell you, because it displays neither.

One request to decline: customers sometimes ask us to watch these numbers and stop them at a certain amount. We don't use the page that way. Their own spend caps are what limit their usage, so send them there.